WPF is the third UI option in the Zoom plugin's UI Integration Guide for Zoom Video SDK Windows, kept in Anthropic's knowledge-work-plugins GitHub repository. A WPF app is written in C#, while the Zoom Video SDK is native C++, so a C++/CLI wrapper sits between them. According to the guide, this is the same C++/CLI wrapper that a WinForms app uses, but a WPF app needs additional WPF-specific handling on top of it.